Saving $2 per million input tokens and $10 per million output tokens relative to Claude Mythos 5 ($10 / $50) brings the price to $8 / $40. The model at that price also has a knowledge cutoff five months later, June 2026 instead of January 2026. Context (1M), max output (128K), adaptive thinking that is always on and the `high` default effort on the Claude API stay the same. That model is Claude Fable 5.2.